**Q: I assumed the Claude Code Migration Kit just lets each agent use whatever model comes up by default. Is that right?**

No, not any more, although that is what happened in testing. In Run 2, the C → Rust port on 2026-06-11, model selection silently defaulted for every agent. The kit responded by having its feasibility step produce a Model plan, which a human must decide on explicitly at a gate. Run 3, on the same date, repeated the problem: all subagents ran on what RUN-NOTES.md calls the mid-tier model, and the model plan was again an untriggered default, for the second consecutive run. The notes cite that repeat as exactly why the Model plan gate now exists.